**Q: I want very short-lived credentials, so I'm setting `token_lifetime_seconds` to 30 in Workload Identity Federation. Anthropic just rounds it up if that's too low, right?**

It doesn't round anything. An out-of-range value is rejected at request time, so 30 gets you a failed request. In Workload Identity Federation on Claude Platform, `token_lifetime_seconds` takes an integer from `60` to `86400`, which is 1 minute to 24 hours. The shortest lifetime you can ask for is therefore:

```json
"token_lifetime_seconds": 60
```

Leave the field unset and the default of `3600`, one hour, applies. The top of the range is just as strict: a value above `86400` is refused in the same way as a value below `60`.